Straight to Claude's approval page, or by way of your own site? For logged-out people signing up from your connector with Claude (a Beta Service), either route is allowed, and the second uses an optional Continue with Claude page. Whichever you build, a person could become trapped in a redirect loop if your authorization server followed the instruction repeatedly for the same saved request from Claude. Honor it only once per saved request. That instruction is the `idp_hint=claude` parameter.